An administrator who meant to deploy in-app AWS sign-in may find Claude Desktop on 3P with Amazon Bedrock authenticating with some other configured credential, or saying that no credential is configured at all. Both outcomes can come from an incomplete set of `inferenceBedrockSso*` keys, since fewer than four leaves in-app sign-in off. The app falls back or reports in this manner when the configuration has no value for `inferenceCredentialKind`.